**`totalMatches` and `countIsComplete` on `GlobOutput` (TypeScript Agent SDK)**

`totalMatches` is an optional number in `GlobOutput`, the result of the `Glob` tool in the TypeScript Agent SDK. It reports how many files matched before truncation. Its companion `countIsComplete` says whether that figure is exact: when it is false, `totalMatches` is a lower bound, because the underlying search truncated its own output. Both fields require Claude Code v2.1.191 or later, the version that Agent SDK v0.3.191 bundles.

```typescript
totalMatches?: number;
countIsComplete?: boolean;
```